Release 0.20.0 of self-hosted Claude Managed Agents won't start if a deployment with a custom authorization service (policy engine) still configures `auth.server/authorizer@v1`. The older release takes nothing except that value, so its settings stay untouched. A service or proxy that inspects the `X-Cma-Extension-Interface` header should be updated ahead of the server upgrade to allow either version. In the new release's settings alone, `server.config` for Kubernetes deployments, the value to set is `auth.server/authorizer@v2`.